**Argo CD full sync for rerunning MCP tunnel setup**

An Argo CD full sync is how an Argo CD-managed Claude Enterprise MCP tunnel reruns its setup component during a domain or ID correction with a setup-issued server certificate. Start the sync immediately after removing the stored domain, with no `setup.force`. It takes the place of the `helm upgrade` command with `--set setup.force=true` that Helm installs without Argo CD use. Research preview tunnels can follow this only on release 3.0.0 or later.